A new specification from Claude lands with Oliver, product owner for a bike-share app. It ends with three items marked as unresolved. His instinct is to read from the top, forward the document to the developers and let them sort those items out along the way.

Claude Academy's AI-native SDLC playbook sets a different order in its requirements and design play. The marked items are the flagged concerns in spec.md, the requirements and design spec that Claude produces from the approved intent.md. Oliver works through them first, because they are the points an analyst would have escalated in a traditional process.

For each concern, he goes to its policy owner and resolves it with them. In the playbook's example spec, every concern names an owner, such as security or the claims-core team. All of this happens before engineering sees the spec.